**Okay, this keeps happening: a student raises a hand and says "why bother learning this when AI can just do it?" and I mumble something vague. Does Claude Academy's teaching AI Fluency course help with that?**

Yes, there's a step devoted to it. The exercise "Exploring AI's Impact on Your Curriculum", in the lesson "AI's impact and your discipline", has you work with Claude through specific examples of students asking "Why learn XYZ when AI can do it?", where XYZ stands for a topic or skill you teach. The goal is to develop answers that are compelling and specific to your discipline. Bring the actual versions you've heard in class and build a response to each one with Claude.